**Two errors in one failed add**

Priya, a data engineer, wants her team's shared plugins, so she adds their catalog from GitHub. Claude Code prints a long failure with two separate complaints, and she can't tell which one matters.

The catalog is a plugin marketplace, the kind of catalog Claude Code installs plugins from. When adding or updating one fails with `Fetching the marketplace from GitHub failed on both attempts`, the full output holds two errors, one labeled `SSH` and one labeled `HTTPS`.

Which one to fix depends on her GitHub account. If she has added an SSH key to it, the SSH error is the one to work on. If she hasn't, she should fix the HTTPS error. Priya never uploaded a key, so she starts on the `HTTPS` line. Should the chosen error turn out to be about credentials, the fixes for `SSH authentication failed` or `HTTPS authentication failed` apply.